**What should I write in my prompt so Claude's markup looks like a lawyer's, with red strikethroughs and notes on the side?**

Spell out the file and the formatting you want. Ask Claude for a new file that copies the contract exactly and has track changes turned on, describe how deletions and insertions should look, and request real margin comments added by a script. This wording covers all of it:

```
Create a new file that is an exact copy of the contract with track changes enabled. The redlines should show deletions (strikethrough red text) and insertions (underlined colored text). Use a script to create real comments or suggestions in the margins of the doc for each edit explaining the issue.
```

Put your business context and concerns ahead of these instructions.